Two kinds of build errors show up in a C# bike-rental booking assistant after an upgrade to `Anthropic` v13, which calls the Claude API at version `2026-10-21`. Some type names for message bodies no longer resolve, and two beta properties are missing from the messages that hold riders' questions.

The first kind comes from renames of the classes that hold a message's `Content`:

| v12 | v13 |
| --- | --- |
| `MessageParamContent` | `MessageContentParam` |
| `BetaMessageParamContent` | `BetaMessageContentParam` |

Replace the old names in fields, parameters and return types. System messages are the exception, because they have a content class of their own (`SystemMessageParamContent` or `BetaSystemMessageParamContent`).

The second kind follows from v13 giving each role its own class. `ClearAt` and `OutputConfig` exist only on `BetaSystemMessageParam`. Set them there, and delete them from code that builds beta user or assistant messages.